The runbook for a warehouse shift-scheduling agent has one unfinished entry: resuming automatic deletion of old session files after a rollback. The agent runs on self-hosted Claude Managed Agents, where this feature is idle cleanup. It deletes a session's `/workspace` files after a set idle time and is turned off for every rollback.

The entry needs three steps, in this order:

1. Confirm that the deployment no longer runs 0.17.x or earlier and, if a backup was restored, that the usual idle limit, such as 7 days, has passed since the restore.
2. Copy the session files that you want to keep.
3. Put back the limit that you wrote down: `dispatcher.retentionDays` on Kubernetes, `CMA_SANDBOX_WORKSPACE_KEEP` on Docker Compose.

Copying comes before the limit because days with cleanup off count as idle time, and sessions past the limit can lose their files within minutes.